A pharmacy-shelf restocking tool broke on a Monday: the tool gateway refused every token from the company's agent servers. A new hire had rerun the first-time setup commands to see what they did.

Those commands belong to agent identity in self-hosted Claude Managed Agents, where the server signs a short-lived token that names each agent. The private signing key is created at the top of the extracted archive:

```bash
mkdir -m 700 agent-identity
openssl genpkey -algorithm RSA -pkeyopt rsa_keygen_bits:2048 -out agent-identity/signing-key.pem
```

The result is a 2048-bit RSA key inside a directory with mode 700. The following step, `./cma-server export-issuer`, writes out the public keys for publishing.

Repeating key creation and the export can overwrite the key and publish another one. Receivers, the MCP servers or gateways that check the tokens, then refuse the tokens that the servers sign, which is the symptom that this team saw.